To have Claude Code deny particular commands, say `ssh` and `curl`, a Claude for Government administrator enters those names in a list on the admin portal's **Config** page. Each name becomes a deny rule covering both the Bash tool and the PowerShell tool. Nothing is on the list until an administrator adds it. The setting is **Blocked shell commands**, and during Claude Code's early access it shows only for agencies that have access.